**Q: Blocked a connector. A dev installed a plugin and Claude Code is talking to that same service again. How?**

The plugin most likely ships its own MCP server for that service. A connector block in your Claude organization stops Claude from using the connector, but it doesn't block a plugin that includes a separate server for the same service. To close that path, restrict MCP servers in the managed settings you install on each developer's computer. Managed MCP configuration controls which servers Claude Code loads, and an allowlist of servers is one way to do it. You can also limit where developers install plugins from with a marketplace allowlist or blocklist in managed settings.